A single question sent to the Claude API from TypeScript is packaged as an object with a role and content, such as `{ role: "user", content: "What is the capital of France?" }`. That object goes into an array named `messages`. Alongside it, the request names a model in `model`, for example `"claude-opus-5-6"`, and gives a number for `max_tokens`, for example `16000`. All three fields are passed in one object to the SDK method `client.messages.create`, with `await` in front of the call.